**A three-table layout for a Zoom bot that keeps state**

To pair a Zoom user with a user of an internal system, a bot can keep a `users` table holding zoom_jid and internal_user_id. Workflow records can go in a `workflows` table with workflow_id, status and payload_json, while an `installations` table carries account_id, bot_jid and created_at. This set of three tables is the one suggested by "Database Integration (Stateful Bots)", an example in the team-chat skill of the partner-built Zoom plugin for Claude, found on GitHub in anthropics/knowledge-work-plugins.